**Matching a user's pick to Claude's question (Claude Agent SDK)**

After a user responds to Claude's clarifying questions, each selection has to be tied to the question that it answers. The Claude Agent SDK does this by question text: the `question` string from the `AskUserQuestion` input serves as the key, and the chosen option's `label` serves as the value. In Python, a choice of "Detailed" is written as follows:

```python
"answers": {
    "How should I format the output?": "Detailed",
}
```

The record holding these pairs is called `answers`.